Every Claude Enterprise Analytics API endpoint has a URL that begins with the same base path:

```
https://api.anthropic.com/v1/organizations/analytics/
```

When calling one of these endpoints with cURL, send two headers. The `x-api-key` header holds the Analytics API key, an Enterprise Admin API key with the `read:analytics` scope that the primary owner creates in claude.ai. The `anthropic-version` header states the API version. The API is available to Claude Enterprise organizations.